**I've rebuilt Office agents sessions on a Claude.ai deployment before. We're now on a gateway. Once I know whose session it is, do I need a different method for walking through the turns?**

No. After a session in a direct provider deployment (a gateway, Amazon Bedrock, or Google Vertex AI) is attributed to a user, the per-turn reconstruction is identical to Claude.ai deployments. Order the `agent.query` spans by timestamp, where each span is one user turn, and read these attributes as the audit trail:

- `user.message`: the prompt
- `tool.input`: what was attempted
- `tool.output`: the result
- `tool.accept_decision`: how permission was decided (`manual`, `auto_accept`, or `deferred`)

The three tool attributes sit on `agent.tool_execution` spans, and `tool.input` and `tool.output` each hold the first 4000 characters.